**I'm new to running a security team and someone pointed me to Anthropic's list of seven projects for defenders. What does it start with?**

Michael Moore's "Seven security projects for defenders to start now," published by Anthropic on December 18, 2026, opens with these four projects:

1. Build observability that agents can use.
2. Build an evergreen estate map, meaning a complete map of your assets that is kept current.
3. Design infrastructure for resilience and flexibility.
4. Shorten vulnerability and patch timelines.

These are longer-term efforts that need time and budget, but Moore gives each project a first step that a team can take now.